Farida's laptop updated Claude Desktop before she had installed the matching programs on her university's Linux cluster, yet her SSH remote session still started. She wants to know how much slack exists.

With `sshHostProgramsPreinstalled` on, a host that lacks the device's own version of a preinstalled program can still work from Claude Desktop 19.39161.1 onward. Claude Desktop runs the newest older version that it accepts:

* **Claude Code**: a version whose last number is up to ten below the device's own, but nothing before 2.1.347.
* **The remote server**: one that shipped with a Claude Code version in that range.

If a device's own Claude Code were 2.1.352, for example, 2.1.347 would be the oldest accepted copy. Claude Desktop 20.3155.0 through 20.12914.0 accept a wider Claude Code range, 2.1.347 through 2.1.358, but Farida should plan for ten in later releases. The host needs an accepted version of both programs.